A novelist on the Max plan keeps his manuscript and character notes in a Claude project. His messages are only a line or two, so he is puzzled about why continuing past his plan's limit costs more than such short questions would suggest. He had assumed that stored documents were free to draw on.

Documents stored in project files count toward the context when they are used in a conversation. Usage credits, the pay-as-you-go usage that Pro, Max, and Ultra subscribers switch to after their included limits are fully used, apply to all tokens processed, and that includes project content. So when the manuscript is used in a chat, its tokens are part of what is billed at standard API rates. He can watch this consumption in real time in Settings > Usage.